Before each merge, Tomasz times his MCP server's `search` tool and pastes the numbers into a spreadsheet next to those from the last release. He wants the pipeline to make that comparison and block any change that is more than 10% worse.

The MCP Inspector CLI does this in two commands. On the release, he runs a load test and saves its summary as a baseline file:

```bash
mcp-inspector --cli <server> --method tools/call --tool-name search \
  --tool-arg query=mcp --load --load-duration 30 --format json > baseline.json
```

On each change, he repeats the same run, names the saved file and sets a regression budget:

```bash
mcp-inspector --cli <server> --method tools/call --tool-name search \
  --tool-arg query=mcp --load --load-duration 30 \
  --load-baseline baseline.json --load-max-regression 10%
```

A figure more than 10% worse than the baseline makes the second command exit `10` (`load_regression`). The two runs need the same shape, so he leaves the tool and duration unchanged.